**Allowed characters in customer key values (Admin API)**

The allowed character set for key values that an Enterprise Frontier Safeguards (EFS) customer sends back consists of letters, digits, `:`, `/`, `.`, `-` and `_`. A platform on Claude Platform that adds the key through the Admin API should accept nothing else. The reason is how the `ant` CLI handles certain input: given a value such as `@.env`, it takes the value for a file name and sends the contents of that file. Since `@` isn't in the set, the check rejects that value.